`DELETE /v1/user_profiles/{id}` erases some things and leaves others. It removes the Claude Platform user profile and the details that you supplied about the end customer, including `name`, `external_user_details`, and `metadata`. Anthropic's trust and safety records about that user profile ID remain. Your workspaces remain as well, along with data stored in them, such as files and message batch results. The delete can't be undone.